**I keep seeing a "Mantle client" mentioned for the C# Bedrock package. When did it appear, and has the way it authenticates changed since?**

The Bedrock Mantle client is a client included in the Anthropic C# SDK's Anthropic.Bedrock package. It was created in version 0.2.0, released on 2026-04-07. Its authentication was touched a week later: version 0.4.0 (2026-04-14) made the Mantle client use an auth header. Versions 0.2.0 and 0.3.0 (2026-04-08) therefore contain the Mantle client but predate the auth header change, and 0.1.0 (2026-03-16) predates the client altogether. For the Mantle client with the auth header, use Anthropic.Bedrock 0.4.0 or later.